**Q: Our Claude reviews keep flagging the same mistakes, and there are a lot of small style comments. How do teams make this improve over time?**

A: Anthropic's AI-native SDLC playbook describes two habits. When a review flags a mistake for the second time, the correction goes into CLAUDE.md, the project's instruction file, as part of that review. Review reads CLAUDE.md, so the mistake is caught from the next PR onwards. Review also flags when a change has made CLAUDE.md outdated.

The second habit is monthly tuning by the tech lead, who rates findings so the reviewer improves and caps the volume of Nits (minor findings such as style and naming) in REVIEW.md, the review policy file. Generated paths and anything CI already enforces are excluded.